`create-settings-command.md`, an example command in Anthropic's plugin-dev toolkit, has a fourth step, "Inform User", that runs after the settings file is written. It tells Claude to give the user five things:

- the file's location, `.claude/my-plugin.local.md`, where `my-plugin` is a placeholder name
- a summary of the current configuration
- how to edit the file manually if needed
- a reminder to restart Claude Code for changes to take effect
- a note that the settings file is gitignored and won't be committed